When a task in Claude's browser reaches a site that requires an account, Claude can sign in for you with a username and password you stored earlier. The feature that makes this possible is called saved logins. Availability is limited to Pro, Max, and Ultra subscribers in the US, and because it is a beta with a gradual rollout, an eligible account may not have it yet.